Two timestamp mistakes lead to a 400 `invalid_request_error` when filtering by time in the Claude Platform Compliance API. One is text the server cannot read as a date or timestamp, reported for instance as `created_at.gte: Input should be a valid datetime or date, invalid character in year`. The other, on the local session list, is a missing offset, reported as `created_at.gte: Input should have timezone info`. Writing `created_at.*` and `updated_at.*` values like `2024-03-01T00:00:00+00:00` or `2024-03-01T00:00:00Z` avoids both; that format is RFC 3339 with an explicit UTC offset.